**New subscriber here. How do I set Claude up so I can pay for extra use past my plan's limits?**

The feature is called usage credits, and it's available on the paid Claude plans Pro, Max, and Ultra. To set it up:

1. Open Settings > Usage in your Claude account.
2. Find the Usage credits section and switch on its toggle.
3. Add a payment method if you haven't configured one.
4. Configure your spending preferences.
5. Click "Buy usage credits," pick an amount, and click "Continue."

The toggle alone isn't enough, because you need purchased credits to cover usage beyond your plan's limits. Claude shows the purchase's expiration date before you confirm.